`served_version_id` and `latest_version_id` on a plugin identify the version members are served and the newest version, and they tell a Claude Enterprise Plugins API client when to look for archives it lacks. Whenever either value is new to you, list the plugin's versions with `GET /v1/organizations/plugins/{plugin_id}/versions` and download the missing ones. Fetch each version a single time: its files never change, and every download counts toward the limit on read requests.